check-sale-profit is one of five skills in Sale & Profit Check for Etsy, a plugin in the Claude marketplace. The skill checks what an Etsy sale or discount does to profit after Etsy fees and costs, and it works for one listing or for many. It is meant to be used before a seller runs a sale, a Black Friday promotion or a coupon.